For a library's catalogue search, Ingrid turns book descriptions into lists of numbers with Voyage AI and ranks them against a reader's question. Her hand-written scoring function divides by the length of both vectors on every comparison, and she suspects the step is unnecessary.

She is right where Voyage embeddings are concerned. An embedding is the numeric vector that represents a text. The evaluation set of the Claude Cookbook guide "Retrieval augmented generation" (July 2, 2024), a guide that pairs Claude with Voyage AI embeddings, states that Voyage embeddings are normalized to length 1. Because of that, the dot product of two Voyage embeddings is equivalent to their cosine similarity.

Ingrid can drop the division, take the dot product of the question's embedding with each description's embedding, and rank by the result. The shortcut depends on the vectors being normalized to length 1.